**What should my Zoom bot do if it gets dropped from a meeting without warning?**

Watch the status callback. For unexpected disconnection, the meeting-bots guide in the partner-built Zoom plugin for Claude checks inside `onMeetingStatusChanged` whether the Zoom Meeting SDK reports `MEETING_STATUS_ENDED` or `MEETING_STATUS_FAILED`. Either status triggers cleanup. Reconnecting is optional, and the guide schedules it only when a flag says to:

```cpp
void onMeetingStatusChanged(MeetingStatus status, int iResult) {
    if (status == MEETING_STATUS_ENDED || status == MEETING_STATUS_FAILED) {
        cleanup();
        if (shouldReconnect) {
            scheduleReconnect();
        }
    }
}
```

Note that `cleanup()` runs before the reconnect check, whichever way `shouldReconnect` is set.